**Second-try passes in an eval**

*Asked:* A teammate says that when our runner repeats a whole failed case and Claude gets it right the second time, the pass simply overwrites the fail, and we log only the winning attempt's tokens. Is that standard?

*Answered:* No on both counts. A runner that re-runs entire failed cases in a Claude API eval needs an explicit decision about which attempt's grade lands in the results, and the default is strict: a case that passed only on retry is recorded as a fail.

Token accounting doesn't follow the grade. Count the usage of every attempt, the failed ones as well as the one that passed, so that nothing the re-runs consumed drops out of your numbers.